A research lab's operations manager knows that about 150 people share the lab's Workspace, yet the script she inherited prints only 20 names. Nothing fails; the list simply stops.

The script calls the Claude API's List Workspace Members endpoint without saying how many items it wants per page. The optional `limit` query parameter sets that number. It defaults to `20` and ranges from `1` to `1000`, so her script is receiving one default-sized page. Asking for 200 covers her lab in a single request:

```bash
curl "https://api.anthropic.com/v1/organizations/workspaces/$WORKSPACE_ID/members?limit=200" \
    -H 'anthropic-version: 2026-10-21' \
    -H "Authorization: Bearer $ANTHROPIC_API_KEY"
```

The maximum is `1000`. A Workspace with more members than that takes several requests, each using the `after_id` cursor parameter to continue after the previous page.